Code that reads a federation rule's workspace enablements from the Claude API finds them in an array whose elements have the type `BetaFederationRuleWorkspace`. That array is the `data` field. Beside it sits `next_page`, declared as a string or null, though in practice it is never anything but `null` here. Together the two fields make up what the beta List Federation Rule Workspaces endpoint (`GET /v1/organizations/federation_rules/{federation_rule_id}/workspaces`) returns.